**K >= 3 and the guardrail exit**

K >= 3 is the minimum streak in the "until plateau" rule of `/claude-api hillclimb`, the workflow that improves a Claude app against a fixed eval in repeated rounds. The loop counts consecutive rounds in which the chosen target improves by less than a threshold called delta, and it declares a plateau only after K of them, with K at least three. Two flat rounds are too few. The rule has a second exit as well: if a guardrail metric (any recorded metric other than the target) regresses outside noise, the loop stops and reports.